**I'm new to Zoom Rivet and my integration is misbehaving. What should I pin down first, before I start reading logs?**

Start with the integration surface. That is step one of the Rivet SDK 5-Minute Preflight Runbook in the partner-built Zoom plugin from Anthropic's `anthropics/knowledge-work-plugins` repository, and it has three checks.

First, confirm that this is a server-side Node.js integration using the `@zoom/rivet` package. Second, confirm the module boundaries, meaning which Rivet modules are involved: Chatbot, Team Chat, Meetings, Phone, Accounts, Users or Video SDK. Third, confirm whether the app needs event receiver mode, API-only mode, or both.